Back from a long sales trip, an account manager can't remember which office days he has already reserved a seat for. His new team lead has also asked which weekdays he tends to come in, so that they can line up their meetings.

Both questions can go to Claude through the Robin (Workplace) integration, which connects Claude to Robin, the platform his company uses to manage desks, rooms and hybrid office schedules. The integration lets users see their upcoming desk bookings, so he can ask in plain language what he has reserved.

It also shows patterns, such as a user's usual desk and the days they are normally in the office. The account manager can ask which days he is normally in and pass the answer to his team lead, and he can check which desk he usually takes.